A backend developer at a logistics firm wants claude-fable-5 to read tiny print on photos of shipping labels. He has seen the Claude Cookbook zoom tool, which crops a requested region and returns it magnified, but expects to untangle it from a whole notebook.

No untangling is needed. The cell holding the tool's schema and implementation is self-contained and can be copied directly into another Python project. It needs only Pillow, plus the anthropic SDK for type annotations. Its imports are:

```python
import base64
import math
from io import BytesIO
from anthropic.types import ImageBlockParam, TextBlockParam, ToolParam
from PIL import Image as PILImage
```

After pasting, he should check the image limits at the top of the cell. `MAX_EDGE = 2576` and `MAX_TOKENS = 4784` suit high-resolution-tier models such as claude-fable-5 and claude-sonnet-5. Standard-tier models need 1568 for both.